Guests at a ski resort ask a chat assistant about lift hours and rentals, and some answers arrive slowly. The backend, written in Python, records start and end times in a spreadsheet by hand, while the team would prefer to see Claude requests in its observability platform.

The Anthropic Python SDK supports OpenTelemetry tracing. A span is the trace record of one operation, and the SDK emits one for each request that it sends. There is a condition: the application has to register an OpenTelemetry tracer provider, the component that produces and handles spans. Once the resort's backend has registered one, every request that the SDK sends shows up as its own span.

From there, the spans can be sent to the observability platform. Anthropic's guide "Set up OpenTelemetry with the Anthropic SDK" covers that step.